**What "AI Fluency" means in Claude Academy**

Claude Academy offers a course titled "AI Fluency: Framework & Foundations". One of its lessons, "Why do we need AI Fluency?", is built around a video that examines what being "fluent" with AI really amounts to and why the question deserves attention.

The lesson treats fluency as something a person develops, and it lists four things that develop together: practical skills, knowledge, insights and values. A fluent person is therefore not defined by technique alone. Values sit on the same list as skills, and all four serve one purpose, which is to help the person interact with AI systems.

The quality of that interaction is described with four adjectives. AI Fluency aims at working with AI in ways that are effective, efficient, ethical and safe. The two lists are easy to confuse because each has four entries, so it helps to keep them apart. The first list names what a learner builds: skills, knowledge, insights, values. The second names the character of the resulting interaction: effective, efficient, ethical, safe.

Two learning goals frame the lesson. By its end, a learner should understand what AI Fluency means and why it matters in today's rapidly evolving technological landscape. The learner should also be able to recognize three emerging ways in which people collaborate with AI, which the course calls Automation, Augmentation and Agency. The first goal concerns the definition and its importance, and the second supplies a vocabulary for describing the different working relationships that a person can have with an AI system.